A wildcard pattern such as `*.example.com` is one of two entry forms accepted in `allowed_hosts`, the reachable-host array of a `limited` Claude Managed Agents (beta) cloud environment. It matches every subdomain but leaves out `example.com`. The other form, a bare hostname, matches one exact host. Neither form carries a URL scheme, port or path. Covering a domain together with its subdomains takes one of each, as in this Python SDK call:

```python
environment = client.beta.environments.create(
    name="site-crawler",
    config={
        "type": "cloud",
        "networking": {
            "type": "limited",
            "allowed_hosts": ["example.com", "*.example.com"],
        },
    },
)
```